About one Messages API request per minute, in every workspace that uses a customer-managed encryption key, is the traffic level behind the usual timing of key events from Claude API organization webhooks (beta). Quieter workspaces wait longer. At that rate, a recovery is usually announced about 30 minutes after the key works again, through `external_key.recovered`. A disabled key, or removed access, is usually announced within 30 minutes through `external_key.failed`, which can show up even as requests continue to succeed.